An administrator rolls out Claude Code on Amazon Bedrock. Developers on v2.1.310 report that long server jobs never appear as `1 MCP task` in the footer, though a friend's terminal at another company shows it on the same version.

The feature they miss is MCP tasks: long jobs that a Model Context Protocol (MCP) server runs itself. Anthropic has to have turned them on for the kind of session in use. Terminal CLI sessions, Agent SDK sessions and GitHub Actions runs have them on v2.1.304 or later.

A stricter rule applies when feature-flag fetching is off, as on Amazon Bedrock or with telemetry turned off. MCP tasks then need an interactive terminal session on Claude Code v2.1.317 or later. The administrator should update the team and have them work interactively in a terminal. The server must also support tasks.